**Who sets up sensitivity label blocking, and is it one list per app?**

*I'm new to administering Claude on an Enterprise plan. Do I have to pick blocked labels separately for Word, Outlook, and the Microsoft 365 connector?*

A single list does the job. It covers the Claude add-ins for Excel, PowerPoint, Word, and Outlook as well as the Microsoft 365 connector. Setup belongs to Owners and Primary Owners of the Claude organization, who connect their Microsoft Entra tenant and then choose, in Claude Organization settings, the Microsoft Purview sensitivity labels that Claude should not work with. If the add-ins are managed from the Enterprise Admin Console, or connect through Amazon Bedrock, Google Cloud Vertex AI, Microsoft Foundry, an API key, or a gateway, the add-in policies are set elsewhere.